Hiking season opens Saturday, and a trail-guide app's route descriptions load slowly from the Claude API. Its developer has no eval, meaning no test of answer quality, and no time to build one this week.

`/claude-api latency-optimize` respects that. It lists first the options least likely to change the answers, none of which is safe unchecked, and marks the ones that most need a quality check. It also suggests the cheapest check he would accept, such as old and new outputs side by side on a sample of real inputs, which here means descriptions for actual trails.

Shipping an unchecked change is his decision, and the subcommand makes the diff if he asks. The label "quality not checked" then travels with the diff, the report and any commit message, and the change is not called a win.